Three weeks after a colleague set up a garden supplier's shopping and merchant agents, Amara inherits the project and wants to know what was decided and where it was written down.

She opens the project's `CLAUDE.md`. The `/scaffold-commerce-agent` command of the commerce-builder plugin (`anthropics/commerce-agents`) tells Claude, once the user approves the plan, to write it there under this heading:

```
## Commerce agent decision record
```

Because both roles were built, each agent has its own subsection. The record includes `domain_search_notes` and `domain_rules`. It states the auth mechanism and the source of the principal (the user or merchant a session acts for), but never a credential. The heading matters beyond documentation: `/add-commerce-flow` and `/author-commerce-evals` read it. When Amara changes a decision, the record is updated so those commands work from the current plan.